Every prompt variant for a trivia-game question checker scores about the same on the developer's test set. He has reread the code that calls the Claude API and found no fault, but he has never questioned the test items.

The part of an eval audit that he needs is task design. An eval is a scored set of cases, and task design checks concern those cases themselves. They cover what is being asked, what counts as correct, and whether the set as a whole can distinguish between the systems being compared. The last point matches his symptom: if the set cannot separate his variants, their similar scores tell him little. He runs a script over all cases for duplicates, balance and broken rows, then reads a sample of twenty to fifty closely.